After a customer matches a version of Anthropic's zero data retention (ZDR) eligibility list, Python code records the result on their Claude API user profile. It needs your `uprof_` profile ID, your `elst_` list version ID, and an explicit `betas` argument. The Anthropic Python SDK method is `client.beta.user_profiles.update`, and printing `policy_attestations` on its return value displays the mark.

```python
client = anthropic.Anthropic()

marked = client.beta.user_profiles.update(
    "uprof_...",
    policy_attestations={
        "efs_edc_20261119": {"type": "list", "eligibility_list_id": "elst_..."},
    },
    betas=["platform-efs-attestation-2026-11-05"],
)

print(marked.policy_attestations)
```